**Enable Claude Tag in this workspace switch and DMs from unconnected members**

The **Enable Claude Tag in this workspace** switch sits at the top of the **General** tab on a workspace's page, opened from the **Channels** tab under **Claude's access**. For a workspace that follows the **Slack** page, the switch that counts is that page's **Respond in all channels** (or **Respond in channels**). Turning the switch off stops organization-billed DMs from Slack members without a Claude account. Claude also stops responding in every channel that follows that switch. One-to-one DMs from members who have connected a Claude account keep working.